During a test rollout, Aisha, a platform engineer, watches a Code session in WSL write a file outside the approved folders without asking. The distro lacks bubblewrap and socat, which she expected to be required, yet the session started.

In Claude Desktop on 3P (third-party), three things replace Desktop's settings for a WSL session: Claude Code's server-managed settings, managed settings in the distro, or a Windows policy with `wslInheritsWindowsSettings`. The session can then run with no sandbox, with or without those two programs. Shell commands can read the Windows drives and write outside `allowedWorkspaceFolders`, the managed list of folders Claude can use, with no prompt in Auto or bypass mode.

Aisha finds which of the three is in force and sets `parentSettingsBehavior` to `merge` there. Desktop's settings then stay, although the settings in force can still undo them, so she reviews their other contents too.